**Q: If we end up going the nightly file route with Claude for Manufacturing, what do I actually get to hand to our IT people?**

You get a written specification. In the `custom-connector` skill of Anthropic's Claude for Manufacturing plugin, this route is Tier 7 of the access ladder, the scheduled export contract. The standard for the deliverable is that your IT team can implement it without a follow-up call. It covers five things:

- It lists the exact fields, with types and units.
- It states the file format, encoding and delimiter.
- It sets the naming convention and the landing path in the M365 folder.
- It gives the cadence and the time window each file covers.
- It says what to do about late or corrected records.